**Does token counting handle async tools?**

I count tokens before each Claude Messages API request. Some conversations now have the wait tool and results marked `status: "running"`. Can I still count those, and what is included?

**Answer:** Yes. Token counting accepts async tools and applies the same rules as a Messages request. Beyond your own content, the count covers three things:

- The wait tool, which Claude calls when it has nothing to do or say until a result arrives.
- The short text that the API itself adds to running results and late results (later `tool_result` blocks for the same call).
- Any call that Claude still receives after a compaction summary.

You don't write or parse the added text, but it shows up in the number you get back.